**Can you assume a mismatched call ran nothing on the server side?**

For strict server tools in the Claude API, a matching call is the condition for running, so a call that doesn't match leaves the tool unexecuted. Strict here refers to strict tool use (`strict: true`), which makes tool inputs follow a JSON Schema. The assumption holds with a single exception, so don't extend it to every server tool: the exception is code execution.